**Ending an outdated approval prompt in a Managed Agents client (Python)**

An approval prompt may still be open when its tool call gets allowed or closed in a Claude Managed Agents session. The reference loop for custom tools (beta; Python 3.11+, `anthropic` 2.19.0+) resolves this after each streamed event by comparing `steps`, the (step, call ID) pairs now needed, with `tasks`, the ones already started. Pairs no longer needed are cancelled, and missing ones are started, for instance running a custom tool that was just allowed. These tasks execute concurrently inside one `asyncio.TaskGroup`.

```python
for key in tasks.keys() - steps.keys():
    tasks.pop(key).cancel()
```